Someone who keeps digital flipbooks in Flipsnack and wants to manage them from Claude needs two things on the Flipsnack side: a workspace on a paid plan, and admin access to it. With both in place, the person can find, create, update, share and embed the flipbook collections in the account, and also read analytics about them. The tool that provides these actions is the Flipsnack connector, which appears in the Claude marketplace.